A consultant setting up Claude for a bakery client wants the first request for post ideas to work, even though the client never finished entering business details in QuickBooks. The content-strategy skill in Anthropic's Small Business plugin handles this with pre-flight validation, a check run before requesting profit and loss data, because a missing profile leads to a dead-end error. The sequence is:

1. Call `company-info`.
2. If the industry comes back as "Unknown," ask: "I need your industry to pull the right benchmarks. What industry are you in?"
3. Save the user's answer with `quickbooks-profile-info-update`.
4. Only then call `profit_loss_quickbooks_account`, which now succeeds.

Skipping the check means the connector returns `profile_info_required` and the user is left not knowing what to do next.